**Which ARN goes in the principal field?**

Someone typing out the key policy statement that limits an AWS KMS key to chosen Anthropic workspaces for CMEK (customer-managed encryption key) has to say who is allowed to use the key. Unlike the organization and compartment IDs, this value is no placeholder; it is entered as written in `AllowAnthropicCMEKCrypto`:

```json
"Principal": {"AWS": "arn:aws:iam::915198916910:role/anthropic-cmek-client-us"}
```

The account number is `915198916910`, and the IAM role is `anthropic-cmek-client-us`.